A Model Context Protocol (MCP) client may get a result from a server built on a protocol version older than 2026-07-28, with nothing in it stating what kind of result it is. The client MUST then assume the value `"complete"`, which keeps older servers compatible. A server on 2026-07-28 has no such latitude: it MUST send the field that tells the client how to parse the result object. That field is `resultType`, found on `ReadResourceResult` and `ListResourceTemplatesResult`, among other results.